**Code review: a Python helper that reads the first content block**

The pull request under review calls the Claude API with no `thinking` parameter and passes the response's content blocks, as a list of dictionaries, to this application helper:

```python
def answer_block(blocks):
    return blocks[0]
```

**Comment 1: position is the wrong selector.** What happens when `thinking` is omitted depends on the model. Claude 5 and later models and Claude Mythos Preview think by default, and other models do not. On the first group, a response can open with `thinking` blocks, so index 0 may hold reasoning instead of the answer. Select by `type`:

```python
def non_thinking_blocks(blocks):
    return [b for b in blocks if b["type"] != "thinking"]
```

**Comment 2: state the thinking mode.** This service does multistep tool use, the kind of agentic work for which adaptive thinking is recommended. In adaptive thinking, Claude determines when and how much to think. Claude 4.6 and later models and Claude Mythos Preview support it:

```json
{"thinking": {"type": "adaptive"}}
```

**Comment 3: revisit the output limit.** `max_tokens` caps a request's total output, with thinking and response text counted together. A value sized for the answer alone leaves no room for reasoning, so raise it to cover both. The sibling services in other languages need the same check: the field is `maxTokens` in Java and PHP and `MaxTokens` in C# and Go.

**Comment 4: handle the cap.** A response that reaches the limit stops with `stop_reason: "max_tokens"`, and the caller should check for that value. Lowering `effort` is no substitute for the cap, since `effort` guides thinking depth without guaranteeing a token count.